**Q: Banks and healthcare names: what operating metrics does the earnings-preview skill from Anthropic's financial-services repo call out?**

For the Financials sector, the skill lists four operational metrics to watch before earnings: NIM (net interest margin), credit quality, loan growth and fee income. Healthcare has three: scripts (prescriptions), patient volumes and pipeline updates. Both lists belong to the second step of the skill's workflow, the Key Metrics Framework, in which Claude builds a company-specific "what to watch" framework ahead of a quarterly report. The earnings-preview skill is part of the earnings-reviewer agent plugin in `anthropics/financial-services` on GitHub, and it has separate lists for Tech/SaaS, Retail and Industrials.